Nothing left to run looks cheaper than the configuration that passed the eval's quality floor, and there is no reason to try the model tier held above the grid. When a Claude cost search reaches that state, it is finished. In the terms of the model × effort cost walk, every unprobed cell projects at or above the incumbent cost c*, and the extension trigger has not fired. The stop rule then applies, and the incumbent cell is reported as the result.